**Q: All the money values in the spend limit approval response are whole cents, so I'm parsing `period_to_date_spend` as an integer. Safe?**

It isn't. In the response from the Claude API's beta Approve Spend Limit Increase Request endpoint, `spend_summary.period_to_date_spend` is a decimal string that may carry fractional minor units up to three decimal places, such as `"12050.5"`. Metered usage is not rounded to whole cents. The value also reads `"0"` when the spend reading is temporarily unavailable.

`spend_summary` is the per-member effective-limit report row and can be `null`. Besides `period_to_date_spend`, it contains `actor`, `amount`, `auto_raise`, `currency`, `period`, `scope`, `source` and `spend_limit_id`. Its `amount` is an integer decimal string, or `null` when no limit applies for that period.